The on-call developer for a travel booking assistant is sorting failed Claude API requests into an alert dashboard. The messages differ, but many mention the reasoning that Claude does before answering, and she wants one category for them.

These thinking errors share a status and type. Each of the following is a 400 `invalid_request_error` response:

- thinking blocks that were modified
- a `signature` that is invalid or missing
- a thinking block placed in a `user` message
- `cache_control` set on a thinking block
- a request whose final assistant block is thinking
- adaptive thinking on a model that doesn't support it
- `budget_tokens` sent with adaptive thinking
- a `display` value that isn't accepted

Because the status and type are the same across all of them, she files them together and reads the message text to tell which fix applies.